A sports trivia bot built on Claude Opus 4.7 does well on past seasons but cannot answer about a tournament held in March 2026. The developer is puzzled, since the model came out in April 2026.

Release date and knowledge dates are different things. Claude Opus 4.7's reliable knowledge cutoff, the date through which its knowledge is most extensive and reliable, is January 2026. Its training data cutoff is also January 2026. A March tournament falls after both. The developer can place recent results in the prompt, where the 1M-token context window leaves plenty of room. Another option is Claude Opus 5.6, whose reliable knowledge cutoff is October 2026.